# Decision Guide: Which Zoom Bot Type to Build

The Zoom plugin in Anthropic's knowledge-work-plugins GitHub repository advises on choosing between an RTMS bot, which reads Zoom Real-Time Media Streams over WebSockets, and a Meeting SDK bot, which joins through the SDK. Its guidance can be applied as five questions.

**Must the bot act in the meeting?** A Meeting SDK bot can send chat messages and reactions. An RTMS bot is read-only and cannot interact at all, so it fits when you only need to observe or transcribe.

**Does it have to control recording?** Full control, covering local, cloud and raw recording, belongs to the Meeting SDK bot, and the plugin recommends it when local recording control is needed. The RTMS bot has none.

**Should attendees see it?** Choose the Meeting SDK bot to appear in the participant list. Choose RTMS if you prefer invisible operation.

**How much do resources matter?** According to the plugin, RTMS is the lighter option because it uses only WebSockets, over which it receives audio, video, text, share and chat. The Meeting SDK bot obtains raw audio, video and share through the SDK and consumes more, since the full SDK is running. When minimal resource usage is the goal, RTMS is the recommendation.

**Whose meetings are they?** For external meetings the plugin suggests RTMS, on the condition that you have permission. For your own meetings it suggests the Meeting SDK.

The plugin summarizes the split by use case. Passive transcription and analytics go to the RTMS bot, while interactive bots, recording and moderation go to the Meeting SDK bot.